**Opus 5.6 is the default in Claude Code, so I figured it would just work once we turned on Zero Data Retention. Am I wrong?**

Being the default doesn't guarantee access. Claude Opus 5.6 is Claude Code's default model on most plans, but it is also a Covered Model and requires data retention. An exception applies when two conditions are both met: Anthropic confirms that your organization is eligible to use Opus 5.6 under Zero Data Retention (ZDR) for its own internal use, and your organization accepts any required terms. If you run Claude Code with ZDR on Claude for Enterprise, ask your Anthropic account team to check your eligibility.